`/buyer-list` is a slash command in the Investment Banking plugin, which Anthropic publishes in its GitHub repository anthropics/financial-services. The command builds a buyer universe for a sell-side process, meaning a set of potential acquirers for a company that is being sold. It covers two kinds of buyer, strategic acquirers and financial acquirers. The frontmatter of the command file, `commands/buyer-list.md`, describes it in one line:

```
description: Build a buyer universe for a sell-side process
```